A kitchen-renovation planner has discussed cabinets, wiring, and budgets with a homeowner at great length. The developer used to swap old turns for a short recap, but now the history lives on the server and each request carries only new messages.

Message threads (beta header `message-threads-2026-08-12`) are append-only, so earlier turns cannot be overwritten with a summary. Compacting means beginning another thread from the summary. Produce the recap in your own code and send it as a normal message in a create request, along with `system` and `tools`:

```json
"thread": {"type": "create"},
"messages": [
  {"role": "user", "content": "Summary so far: oak cabinets chosen, wiring quote pending. Next: countertops."}
]
```

No additional beta header is required, and the method works on every model and platform where threads are supported. Continue from the new response `id`.